Sofia has just become brand owner at a startup. She's looking at the project picker on claude.ai/design with a folder of logos and decks ready, and she can't see where to hand them over.

In standalone Claude Design, setting up a design system (the reusable colors, typography, components, and layout patterns that Claude extracts from brand assets) begins with the organization:

1. Click the current organization name in the lower left corner of the project picker.
2. Select the right organization, or create a new one.
3. Complete the onboarding flow that she is redirected to.

Sofia can upload her brand and product assets during onboarding. If she finds more files later, she can add them afterward from organization settings. These steps apply to standalone Claude Design, which has its own setting, separate from the Design systems setting for Claude plans.